**Can a coordinate from a browser call be reused for a desktop click?**

*Our Claude request declares the browser use tool alongside computer use. I assumed they share one screen grid and one handler table.*

They share neither. The browser use tool, meant for tasks that stay inside webpages, can be declared in the same request as `computer_toolset_20260801`, but the two toolsets operate independently and each has its own coordinate frame. Apply a coordinate only within the toolset whose call carried it.

A handler table keyed on `name` alone will also misroute calls, because some members, `screenshot` and `key` for example, exist in both toolsets. Read `toolset_name` on each `tool_use` block to see which one is being called; computer use calls carry `"toolset_name": "computer"`.